A bakery owner heard about an early version of Anthropic's work agent from a founder friend and wants to know who tested it and what changed before the wider launch. Anthropic began the research preview of Claude Duet, its proactive agent for work, with startups, founders, and small businesses, and expanded to more users and countries afterward. According to Anthropic, those first users helped hone the agent's judgment, which matters because an agent working on its own has to decide when to check in, when to ask for permission, and when a task is done. Anthropic said the preview shaped the December 10, 2026 release in four ways. Claude Duet finishes more of the work, interrupts the user less often, integrates more deeply with other Claude products, and shows more of what it is doing.